Hi all, week one with the Claude API and I'm using the Java SDK. I'd expect model names, requests and responses to be split across separate packages, something like one for models and one for responses. How many do I have to hunt through for an ordinary, non-beta message?

**Reply:** Just one. For a non-beta Messages request, sent through `client.messages()`, all four of these types come from `com.anthropic.models.messages`: `MessageCreateParams` is the request type, `Model` is the model type, `Message` is the response type, and `StopReason` sits beside them.

```java
import com.anthropic.models.messages.Message;
import com.anthropic.models.messages.MessageCreateParams;
import com.anthropic.models.messages.Model;
import com.anthropic.models.messages.StopReason;
```

Check the `MessageCreateParams` line when your IDE fills it in. A second class with that name exists in `com.anthropic.models.beta.messages`, and it is meant for `client.beta().messages()`.